**Q: `browser_state.tabs`: only the tabs that changed, or everything?**

Everything. In the Claude Messages API, the `tabs` array of a `browser_state` block (sent in a `tool_result` after a browser toolset member call) lists all tabs open in the browser after the call. It is the full inventory, not a delta, so unchanged tabs appear again each time.

Three rules apply. The array holds at most 100 entries. It may be empty. Whenever it is non-empty, exactly one entry must carry `active: true`, which rules out both zero active tabs and two.

```json
"tabs": [
  {"tab_id": "t1", "title": "Search", "url": "https://example.com/search"},
  {"tab_id": "t2", "title": "Cart", "url": "https://example.com/cart", "active": true}
]
```